Spotting trouble early and examining it afterward are separate jobs for someone operating a Claude Platform MCP tunnel, a research preview feature. The first calls for alerting whenever the tunnel stack shows unusual traffic, errors or warnings. The second arises once a breach is suspected, and it holds the replacement tunnel offline until three sources covering the suspect period are inspected: MCP server logs, cloudflared logs and proxy logs. The two practices are log monitoring and log review. For Claude Enterprise, compromise handling follows different steps.